A beekeeping supply shop's assistant recommends a different supplier after reading a stock record, and the developer can't tell what in the record drove the choice. Only the tool calls are being logged.

Interleaved thinking, Claude's reasoning between tool calls, can be read directly. In the Python SDK, the request sets adaptive thinking with `display` as `"summarized"`:

```python
response = client.messages.create(
    model="claude-opus-5-6",
    max_tokens=16000,
    thinking={"type": "adaptive", "display": "summarized"},
    tools=tools,
    messages=messages,
)
```

Here `tools` and `messages` are the app's tool definitions and conversation. The developer then reads the thinking blocks in every response of the loop, because reasoning isn't confined to the first one. When a request returns a tool result, the response from Claude Opus 5.6 can open with thinking about that result. Claude determines when a result needs more thought, so some responses may have none.